**Q: We run cache-heavy traffic across a few Claude models. Is the discount on cache hits one platform-wide percentage?**

It isn't. A prompt cache read is billed as a share of the model's base input price, and the share depends on the model:

- **2.5%:** Claude Fable 5.2, Claude Mythos 5.2, Claude Fable 5.1 and Claude Mythos 5.1
- **5%:** Claude Opus 5.6, Claude Opus 5.5, Claude Sonnet 5.6 and Claude Sonnet 5.5
- **10%:** models such as Claude Sonnet 4.6

For example, Claude Sonnet 4.6 has a base input price of $3 per million tokens, so its cache reads cost $0.30. Claude Sonnet 5.6 takes 5% of $2, or $0.10, and Claude Fable 5.2 takes 2.5% of $8, or $0.20, per million tokens read.